# Dated Timeline: Web Access, SSE and Streaming Output in Claude Code

Claude Code's connections to the outside grew in steps during April and May 2025. This timeline follows three threads: Claude reaching the web, Claude Code connecting to MCP (Model Context Protocol) servers over SSE (server-sent events), and print mode streaming its output.

**April 2, 2025.** Version 0.2.53 shipped a new web fetch tool, with which Claude could view URLs that the user pasted in. Version 0.2.54 added support for the MCP SSE transport.

**April 17, 2025.** Version 0.2.66 taught print mode, the non-interactive mode selected with `-p`, to stream its output:

```bash
claude -p --output-format=stream-json
```

Version 0.2.70, dated the same day, made network commands like curl available for Claude to use and let Claude run multiple web queries in parallel.

**May 8, 2025.** Version 0.2.105 announced that Claude could search the web.

**May 9, 2025.** Version 0.2.106 extended the SSE work by allowing MCP SSE server configs to specify custom headers.

Read by need, the timeline gives a first version for each capability. Viewing a pasted link began with 0.2.53, curl and parallel queries with 0.2.70, and web search with 0.2.105, so fetching preceded searching by about five weeks. An SSE server could be connected from 0.2.54, but a config that set its own headers needed 0.2.106. A program that consumed streamed output from `claude -p` depended on 0.2.66 and the `stream-json` value of `--output-format`.